The three Managed Agents paths `/v1/agents`, `/v1/environments` and `/v1/sessions` share one set of data handling terms on Claude Platform. A request to any of them is not eligible for HIPAA. It is also not eligible for zero data retention (ZDR), with a single exception for self-hosted Managed Agents under Legacy ZDR. Claude Managed Agents is in beta, and these terms apply equally when a session is working on an outcome, a defined end result that a grader scores against a rubric.